**Can two Managed Agents sessions see each other's files?**

*Here's what I'm trying to do. One session writes notes to disk, and I'd like a second session to pick them up. Both use the same cloud environment, so they share a disk, don't they?*

They don't. In a cloud environment for Claude Managed Agents (beta), sessions do not share filesystem state, and each session has its own isolated Linux container.

Memory stores behave differently: sessions that attach the same memory store share that store. For your notes, attaching one memory store to both sessions gives them something in common. Keep the same fact in mind when you want sessions kept apart, since separate containers do not separate a store that both sessions attach.